Priyanka directs engineering at a software company. She can see that her platform team relies on Claude, but she cannot tell which kinds of work account for the money or where people keep getting stuck.

A smart report in Claude Enterprise gives her that breakdown. Once a team, a date range and the products are chosen, Claude reads a sample of the team's transcripts. It doesn't read every one. From the sample, Claude groups the work into workstreams and presents three things: the spend for each workstream, the deliverables the team produced, and the most common points of friction. Priyanka can therefore set cost beside output for each line of work, keeping in mind that the picture rests on sampled transcripts.